**Testing that a mod closes its pane**

Suppose you want a test showing that a Claude Code mod closes its pane. The test needs to cause the closing the way it happens through the mod itself, for example by pressing the pane's close button so that the mod's code runs. This indirect route is required because tests written with `claude-code/testing` have no way to fire mods API calls on their own, and closing the pane is the mods API call `ui.close`.